**401 and 403 errors on the Claude Academy enrollments endpoint**

`GET /v1/organizations/academy/enrollments` in the Admin API returns 401 when the key isn't an Enterprise Admin API key, was disabled or deleted, or was only partly sent. Console Admin API keys and Developer API keys don't work; send the whole of an active Enterprise Admin API key. A 403 with `Missing required scopes. Got: {scopes} Needed: {scopes}` means that the key lacks the `read:academy` scope. Create a key with that scope to fix it.